Ten Zoom Phone API operations manage rooms. Two list rooms, one adds a room, and three get, update or remove a particular room. The last four handle what a room is given: one pair assigns and removes calling plans, and another pair does the same for phone numbers. All ten sit beneath the path `/phone/rooms`. In the endpoint inventory that the Zoom plugin's rest-api skill provides (GitHub repository anthropics/knowledge-work-plugins), this group carries the tag Zoom Rooms.